**Why the cheat sheet sounded generic**

Marcus founded a small scheduling-software company and still does most of the selling himself. He typed a rival's name into Claude, asked for a cheat sheet to beat them, and gave no other information. He wants something that matches the calls he actually has with clinic managers.

What Marcus is after is a battlecard, a quick-reference sheet for competing against a specific vendor. To create battlecards that reflect real selling situations, Claude needs context in three areas: details about his product, details about the competitor, and his typical sales scenarios. So Marcus explains what his software does, shares what he knows about the rival, and describes how his deals usually go, including who buys and which objections come up. He can also connect his CRM, such as HubSpot or Salesforce, so that Claude pulls his closed-lost deals automatically.